A business owner who wants Claude to plan payroll, close the month or write a Monday brief has two ways to do it. If Cowork is visible, the work can happen there. If it isn't, starting a new conversation in Claude and following identical steps is the alternative. These multi-step workflows come from the Claude for Small Business plugin, so missing Cowork does not rule out using it.